A workspace can reach the member limit that Anthropic set for it, and a request to add another user through the Claude API then fails with HTTP status 400. To recognize this case after calling Create Workspace Member, read `error.details.error_code` in the response body. When the member limit is the cause, that field holds `workspace_member_limit_exceeded`.